**Case study: a second MCP server arrives**

A support team runs a self-hosted Claude Managed Agents deployment whose agents call a ticketing MCP server. Keycloak, the open-source identity and access management server, is their authorization server. It accepts the workload authorization grants that the deployment signs, in a realm whose issuer URL is `https://keycloak.example.com/realms/tickets`. The team now wants the same agents to reach an inventory MCP server, and an engineer proposes adding its scopes to the `tickets` realm.

The administrator declines. Keycloak doesn't check a grant's `typ`, `agent_id`, or `resource`, and the setup steps exist to make up for those three gaps. The realm boundary is the substitute for the `resource` check: a realm serves one deployment's agents and one MCP server with one tenant. If both servers shared `tickets`, one of them could get a token that the other accepts. A second deployment would need a separate realm under the same rule.

The inventory server therefore gets a new realm, and the realm setup is performed again in full. No step is skipped, and every default that the steps don't change is kept. One value cannot be copied over. On the **Advanced** tab of the deployment's client, the **Custom audience mapping** runs from the deployment's identity provider to the realm's issuer URL, so the new realm's client must name the new realm's URL rather than the `tickets` one.

The administrator also briefs the deployment's operator. For the new realm, the operator lists only the inventory server's full URL, and no other server may sit under that URL's path.